**Bare model IDs versus parseable YAML**

For a plain column of model IDs from the Claude API, the `ant` CLI can select the `id` string with the GJSON-path flag `--transform` and print each one as an ordinary line:

```bash
ant models list --transform id --format yaml --raw-output
```

A YAML parser downstream calls for something else, namely one YAML list holding all of a list's items or a stream's events. Dropping `--raw-output` produces that list, which is the normal behavior of `--format yaml`.